Staff at a warehouse operator click **Sign in with Claude Console** in Claude Desktop on 3P and can't complete it. The network engineer, Ayo, suspects the outbound firewall allowlist, since the app is set to use Anthropic's Claude API (`inferenceProvider` set to `anthropic`).

Claude Console sign-in requires devices to reach these hosts:

```
api.anthropic.com
platform.claude.com
hcaptcha.com
*.hcaptcha.com
challenges.cloudflare.com
```

Three more are required if users sign in to Claude Console through single sign-on:

```
api.workos.com
auth.workos.com
sso.claude.com
```

Ayo's company uses single sign-on for Claude Console, so he allows all eight entries. A company without single sign-on for Console needs the first five.